**A colleague told me that once Claude starts reasoning before it answers, the request can't qualify for zero data retention. True?**

Not for adaptive thinking, the mode in which Claude decides for each request whether to think and for how long. Its status for zero data retention (ZDR) is eligible, and the endpoint that this status applies to is `/v1/messages`, the Messages API endpoint.

The eligibility carries a qualification: restrictions apply to Covered Models. So the feature itself doesn't rule out ZDR, yet you can't treat every model that supports adaptive thinking as unrestricted. Check whether the Claude model that you call is a Covered Model, and read those restrictions in Anthropic's data handling documentation before relying on ZDR.